**Microsoft Foundry and Anthropic's role in Claude's Office add-ins**

Microsoft Foundry, formerly called Azure AI Foundry, is one of the platforms that Claude's Office add-ins can use, either directly or through a gateway. On this platform Anthropic operates the Claude models as an independent processor for Microsoft, and Anthropic's data use terms apply. A Foundry deployment is hosted either on Azure or on Anthropic. For deployments hosted on Anthropic, prompts and responses are processed on Anthropic's infrastructure.